Where should approval logic go in a food-truck inventory app? Its developer planned to wait until the agent announces that it is stuck, then hunt for whatever needs a decision.

Claude Managed Agents signals that state with an idle event whose stop reason is `requires_action`. In the Java loop, that branch just keeps streaming. Each paused tool call is answered at its own event, and this holds after a reconnect too:

```java
var ask = Optional.of(BetaManagedAgentsAgentEvaluatedPermission.ASK);

if (event.isAgentToolUse()) {
    var call = event.asAgentToolUse();
    if (call.evaluatedPermission().equals(ask)) confirm.accept(call.id(), approve(event));
} else if (event.isSessionStatusIdle()) {
    if (!event.asSessionStatusIdle().stopReason().isRequiresAction()) break;
}
```

`confirm` and `approve` are the app's own helpers. `confirm` sends a `BetaManagedAgentsUserToolConfirmationEventParams` with `ALLOW` or `DENY`, and `approve` asks a person or applies a rule, denying when unattended. `isAgentMcpToolUse()` events get the same treatment.